Customers keep asking a developer at a software vendor whether they can pay Anthropic themselves for the Claude usage inside his product, without handing over their API keys. He wants to know what his company has to build and whether anyone must approve it.

Anthropic's linked billing does this, and it is in beta. It lets a customer pay for Claude usage in a partner's product from the customer's own Claude Platform organization. A partner that wants to support it reads the docs first and then creates an OAuth app in the Claude Console. Whether a review follows depends on how the partner is billed: unless the partner's organization has invoiced billing, Anthropic reviews the app before it goes live. If his company is not on invoiced billing, he should plan for that review to come before launch.